`set_claude_project_tag_key_ids` and `removed_claude_project_tag_key_ids` are two optional string arrays in the Compliance API activity feed (`GET /v1/compliance/activities`). Both appear on `ccr_routine_tags_updated`, for Claude Code routines (scheduled tasks), and on `ccr_session_tags_updated`, for Claude Code sessions. The first array holds the tagged IDs of tag keys whose value was set or changed. The second holds the tagged IDs of tag keys whose value was removed.